The storage destination for a customer's own bucket in Enterprise Frontier Safeguards (EFS) can't be deleted by the platform after a workspace uses the bucket. The customer who holds the bucket should plan to keep three things: the bucket itself, any key of their own, and Anthropic's access to both the bucket and the key.